**Q: A while back I gave a few people a $0 or $1 limit in Claude Enterprise so they couldn't run up extra usage. Those limits won't matter once Standard and Premium seats are gone, will they?**

They will matter more. Any spend limit set for an individual user stays in place after the Claude Enterprise seat migration, and what it counts changes. On Standard and Premium seats, a per-user limit counts only usage credits, which your settings call "extra usage". On usage-based seats, it counts all of that user's usage. Someone with a $0 limit is blocked right after migration, and someone with a very low limit, such as $1, can be blocked soon after. Raise those limits before migrating.